Hard-delete, in Anthropic's Compliance API, is the removal of content by a call to a `DELETE` endpoint. The caller of that endpoint controls the action, and its effect is permanent: the content is not retained, and no recovery window follows. A workflow able to issue such a call, for instance one that enforces data loss prevention rules, should fetch the target content and store it in an archive before it sends the request.